A forestry data company's agent runs scripts that download terrain files from an address typed as `Tiles.Example.com`. The Kubernetes administrator also believes that network policies seal off every other route out of the sandboxes.

Two checks in the upgrade to self-hosted Claude Managed Agents 0.20.0 apply. Sandbox code that uses the egress gateway, which handles outbound requests, should write hostnames in lowercase, or its requests can be refused. The scripts should say `tiles.example.com`.

The administrator's assumption needs testing as well. Some network plugins let pings bypass network policies, so sandboxes on Kubernetes might be able to send data out in pings. Confirm that pings are blocked on the cluster rather than relying on the policies alone. The hostname rule concerns any deployment with the egress gateway, and the ping risk is specific to Kubernetes.